An independent game developer named Aiko announces updates in many places: a Discord server, Bluesky, Mastodon, YouTube, and her studio's LinkedIn page. She has been checking whether one automation tool reaches all of them, and the LinkedIn page is her particular worry, since it is separate from her personal profile.

Every place on her list is covered by iHatePosting, a plugin in the Claude marketplace that is a social media automation skill for the iHatePosting CLI (command-line interface). Its listing says it works across 15 platforms: X, LinkedIn (profiles and pages), Instagram, Facebook, Threads, YouTube, TikTok, Pinterest, Bluesky, Mastodon, Google Business, Discord, Slack, Telegram, and Tumblr. LinkedIn support is stated for both profiles and pages, which settles the question about her studio's page. If she later adds TikTok, Telegram or Tumblr, those are among the 15 as well.